A marketing operations lead at a large retailer has an approved campaign brief, but nothing is live yet. Pages still need to be written into the content system, images need labels, and someone has to check everything against the brand rules. She wonders whether any software does that middle stretch of work rather than just drafting copy.

Gradial, a North American software startup profiled in an Anthropic customer case study, is built for that gap. It is an AI-native platform that executes the operational work between a marketing brief and a live campaign for enterprise teams. Its AI agents handle workflow execution across content authoring, asset tagging, governance, QA (quality assurance) and AI search optimization. The case study is titled "Gradial scales enterprise marketing execution with Claude Opus 4.7."